**Explaining a jump in daily Claude spend**

A podcast transcription service saw its Claude cost climb during the first week of September, and the backend developer can't tell which workspace, model or kind of token caused it. The cost endpoint of the Usage and Cost Analytics API (beta) answers this, because all seven dimensions fit in one request. The Python SDK sends the beta header and fetches further pages itself. A Claude Console organization authenticates with an Admin API credential.

```python
client = anthropic.Anthropic()

rows = client.beta.organization.analytics.cost.list(
    starting_at="2026-09-01T00:00:00Z",
    ending_at="2026-09-08T00:00:00Z",
    time_bucket_width="1d",
    group_by=[
        "workspace_id",
        "model",
        "service_tier",
        "context_window",
        "inference_geo",
        "cost_type",
        "token_type",
    ],
    limit=1000,
)

for row in rows:
    print(row.starting_at, row.group.workspace_id, row.group.model,
          row.group.token_type, row.cost.amount)
```

Each row is one day and one combination. The day is `row.starting_at`, the dimensions are on `row.group`, and the cost is `row.cost.amount`.